**Q: Setting campaigns and journeys aside, which tools does the Attentive plugin give Claude for audiences, email and writing?**

The Attentive MCP server, which links an Attentive account to Claude and other AI assistants, has tools for segments, email, copy and links. On its Claude marketplace listing these include:

```
create_segment
delete_segment
create_email_template
get_email_template
get_email_branding_styles
get_creative
generate_copy
create_short_link
```

The first two concern audience segments, which are built from the account's subscriber and product attributes. Three names refer to email: `create_email_template`, `get_email_template` and `get_email_branding_styles`. The list also has `get_creative`. The last two, `generate_copy` and `create_short_link`, match the copy generation feature, which drafts message copy and creates tracked short links. Available channels and features depend on the Attentive account and its enabled capabilities.